An engineer on a finance operations team maintains a hand-written filter that strips receipt links and merchant details from expense records before Claude reads them. Each new question from the controller means rewriting the filter.

Programmatic Tool Calling (PTC) on the Claude API suits this job, because Claude writes the code that calls the tools and condenses their results in the Code Execution environment. In the Claude Cookbook's Python expense example (November 24, 2025, `claude-sonnet-4-6`), the stdout in the final response was a compact report instead of raw line items. Each over-budget employee got only a name and ID, budget limit, travel spending and excess:

```
Alice Chen (ENG001)
  Budget Limit: $5,000.00 (Standard)
  Travel Spending: $9,177.88
  Exceeded By: $4,177.88
```

Claude then wrote its closing text summary, which repeated these figures for all three over-budget employees.